**Browser sign-in redirect URI for the local Microsoft 365 connector**

The local Microsoft 365 connector in Claude Desktop on 3P needs `http://localhost` as a redirect URI on its Entra app for browser sign-in. Under **Authentication**, open **Redirect URI configuration** and select **Add redirect URI** (**+ Add a platform** on older portals). Pick the **Mobile and desktop applications** card, which is the Windows, UWP, and Console card rather than the iOS / macOS one. Leave the suggested URIs unchecked, type `http://localhost` in **Custom redirect URIs**, and select **Configure**. Entra then redirects to a listener on the device.